**Q: My team now thinks every UI we ship should be an MCP App. Is that right, or is a plain web app ever the better call?**

A regular web app might be simpler in some cases. MCP Apps, interactive HTML interfaces that Model Context Protocol (MCP) servers render inside a host's chat, offer four advantages: context preservation (the UI stays in the conversation), bidirectional data flow with the server's tools, integration with capabilities the user has connected to the host, and the security guarantees of a sandboxed iframe. If a use case doesn't benefit from those properties, consider the ordinary web app. When you want tight integration with the LLM-based conversation, MCP Apps are a much better tool.